**CLIs such as `gh` as Claude Code's route into other systems**

A command-line interface (CLI) is usually the easiest way for Claude Code to reach information held in another system, such as an issue tracker or an error dashboard. `gh` is a good example: once it is installed and signed in, Claude opens pull requests and reads review comments without needing any explanation from you. For a CLI that Claude hasn't seen before, it is enough to point Claude at the tool's `--help` output.